**Claude Haiku 4.5 and Claude Sonnet 4.5 checklists compared for Claude Sonnet 5.6**

The Claude Haiku 4.5 checklist for moving to Claude Sonnet 5.6 matches the Claude Sonnet 4.5 checklist except for one item. Only the Haiku 4.5 version says to replace any advisor that the model rejects and to expect encrypted advice. Replacing assistant prefills and replacing the `output_format` parameter are on both lists. The step that limits batch requests to 128,000 output tokens is on neither.